The primary thread is the only place where a client's words count as intent under the `auto` tool permission in a Claude Managed Agents (beta) multiagent session. Two things sent there qualify: the text of a `user.message` event and the description in a `user.define_outcome` event. Content in subagent threads never qualifies. Intent is not the only input, however. The server can read other text in the session, and that text can influence its decision on a tool call, including toward allowing the call.